`error`, when it takes the place of the code in a callback from `auth.claude.com`, means that Linked billing created no connection. A connection in this Claude Platform beta is the link between a customer's Claude organization and one of your user profiles. Your back end looks for the parameter after the `state` and `iss` checks pass and before any code exchange. In Python, with the callback's parameters in `params`:

```python
if "error" in params:
    raise PermissionError(params["error"])
```